**If a Compliance API remote session transcript shows an `allow` for a tool call, can I record that the tool ran?**

No. Entries whose `role` is `control` hold permission requests and the answers to them, and an `allow` there is not proof that the call ran. A tool result in the transcript doesn't prove it either. The record can also have gaps, because both calls and approvals can be incomplete. One such gap is visible: an `assistant` entry with `content_unavailable` true can stand for tool calls that were withheld. When reading output from `GET /v1/compliance/apps/sessions/remote/{claude_remote_session_id}/messages`, log an `allow` as an answer to a permission request, not as an execution.